**What does Auto mode tell the model provider about a session?**

*I run Claude Desktop on 3P against the Claude API and I'm thinking about allowing Auto mode. Who decides that an action is too risky, and what leaves the machine for that decision?*

In Auto mode, a safety check looks at the actions Claude wants to take and blocks any that it judges risky. Claude Desktop on 3P sessions ask your model provider to perform that review. With `inferenceProvider` set to `anthropic`, the provider is Anthropic's Claude API.

The review request carries context. Every request that asks for a review also describes the session to the provider, and folder paths and a user name are examples of the details included.